**I've worked in financial services for years. I assume Anthropic's NBIM webinar is only a customer testimonial with nothing practical in it?**

Anthropic's description lists more than that. The on-demand webinar with Norges Bank Investment Management (NBIM), Anthropic and AWS does include NBIM's real-world customer story, but that is one of three stated learning topics. A second covers what Anthropic and AWS are seeing in the financial services industry (FSI) and the urgency around AI, including the business impact related to financial services use cases. The third is practical implementation frameworks and resources. Anthropic also says that viewers can explore market trends shaping the future of AI in financial services and see live demonstrations of the technologies involved.